**YouTube cookies on Anthropic websites**

`__Secure-ROLLOUT_TOKEN` (functionality), `__Secure-YNID` (support preferences), `VISITOR_INFO1_LIVE` (security advertising) and `VISITOR_PRIVACY_METADATA` (functionality) are YouTube cookies on .anthropic.com and .claude.com that last 6 months. `__Secure-YEC` and `__Secure-YENID` are YouTube security cookies on the same domains lasting 13 months, and `YSC` is a security cookie that lasts for the session. Anthropic lists all seven as necessary cookies, which cannot be refused.